Covered credentials such as `ANTHROPIC_API_KEY` and `NPM_TOKEN` read as empty when a remote MCP server's `url` or `headers` references them in Claude Code, but you can still pass one on purpose. Copy the credential into an environment variable with a name you choose, then reference that name. For instance, after copying the value into a variable called `API_KEY`, which is outside the covered set, this header expands as written:

```json
"headers": {
  "Authorization": "Bearer ${API_KEY}"
}
```